Tendai, a data engineer, has a prompt for the Claude API and a text file of requests that colleagues once sent him. He wants to measure the prompt but is unsure what he should be running and how many times.

His file is the beginning of an evaluation dataset: the collection of inputs that get fed into the prompt during a prompt evaluation. Claude Academy's "Building with the Claude API" course describes the procedure in terms of pairs. For each combination of prompt and input, the prompt is run and the results are analyzed.

If Tendai has one prompt and ten inputs, that makes ten runs to analyze. If he writes a second version of the prompt and feeds it the same ten inputs, there are twenty combinations, each run and analyzed in the same way.